# PR Steward: what it does and what it needs before setup

PR Steward is a Claude feature that works on GitHub pull requests. In a repository where it is on, it pushes commits to pull requests to address review feedback. It also attempts to fix checks that fail and to resolve merge conflicts. Each repository has its own setting that decides whether PR Steward starts by itself or waits until someone asks for it.

Setup happens at two levels. PR Steward is first turned on for the Claude organization, and then for each repository individually. The person who does this needs an Owner role or the Claude Ship Admin permission.

The requirements fall on two sides, Claude and GitHub.

**The Claude organization**, which is managed at claude.ai, has to qualify for PR Steward. It also needs usage credits, because they pay for the work that PR Steward does. Finally, the GitHub connector must be on at **Organization settings > Connectors**. With the connector on, people in the organization can connect their GitHub accounts to Claude.

**On GitHub**, three kinds of access are involved. The person doing the setup either holds them or works with someone who does:

* Owner of the GitHub organization, to install the Claude GitHub App and link it to the Claude organization.
* Admin of the repository, to add branch rules. If the repository is private, a paid GitHub plan is needed as well.
* Push access to every repository being added, held by the GitHub account that is connected to Claude.